**From an instance ID to a handler call**

Running a one-click action in the email-agent demo (anthropics/claude-agent-sdk-demos, Actions Specification v2) takes only an instance ID and an `ActionContext`; the parameters are already stored on the instance. The ID leads to the instance, whose `templateId` leads to the template. A line reading `Executing action:` plus the instance's label goes through `context.log`, then `template.handler(instance.params, context)` does the work and its `ActionResult` is handed back. The TypeScript method that performs this sequence is `ActionsManager.executeAction()`:

```typescript
async executeAction(
  instanceId: string,
  context: ActionContext
): Promise<ActionResult>
```